Priya, a platform engineer at a hospital network, routes all of her team's model traffic through an internal proxy and wants Claude Code to go the same way, including for work on patient records.

The route works, but not for that data. Her Claude Enterprise organization has the HIPAA configuration applied, the setting that brings local Claude Code and Cowork sessions under its Business Associate Agreement (BAA) with Anthropic. Claude Code through an LLM gateway or a custom base URL stays available, yet those sessions run without the HIPAA configuration and the BAA doesn't cover them. Protected health information (PHI) must be kept out of them.

For PHI, developers can use Claude Code in the terminal, signed in with their Claude Enterprise account and connected directly to Anthropic rather than through a gateway or cloud provider.